**Putting a new plugin first in the request doesn't put it first in the Bundle**

A Claude Tag Bundle holds plugins P, Q and R in that order. You send S, R, P, listing the new plugin S up front and leaving out Q. The stored result is P, R, S: Q is removed, P and R keep their earlier relative positions, and S follows them. With several additions, they would trail in the order sent. This is how Update Bundle Plugins behaves in the beta Claude Tag API (Claude Enterprise only), and it means the request can't reorder plugins.